**Q: I usually keep a Claude Code session open in one terminal and install plugins from a second one. I still have to run `/reload-plugins` in the first session before it sees them, don't I?**

No. Claude Code 2.1.337 improved that case: an open session can now load a plugin that was installed by `claude plugin install` in another terminal without your running `/reload-plugins`.

The improvement also covers a second route. Plugins installed by a SessionStart hook can likewise be loaded by an open session without the reload command. So whether the install came from `claude plugin install` in a separate terminal or from a SessionStart hook, a session on version 2.1.337 can pick the plugin up with no `/reload-plugins` step.